"Can I just see who finished?" asks the head of people at a furniture design studio. Her developer had started sketching a script, then wondered whether code was needed at all.

For a look at the organization's report, it isn't: **Org reports** in Claude Academy, Anthropic's site of courses on using Claude, shows it without any code. The Admin API's enrollments endpoint, which lists each member's record in each course, suits jobs where another system uses the data:

- showing completed Claude Academy courses in a learning management system
- matching completed courses with the studio's own list of teams or departments
- recognizing members who earn a badge

If she later wants completions sorted by the studio's departments, the endpoint fits. It requires a Claude Enterprise organization without HIPAA readiness enabled, plus an Enterprise Admin API key with the `read:academy` scope.